`CLAUDE_CODE_DEBUG_LOG_LEVEL` sets the minimum log level that Claude Code writes to its debug log file. Five values are accepted: `verbose`, `debug`, `info`, `warn`, and `error`, with `debug` as the default. Choosing `verbose` adds high-volume diagnostics, such as the full output of a status line command. Raising the level to `error` reduces noise in the file.

```bash
export CLAUDE_CODE_DEBUG_LOG_LEVEL="verbose"
claude --debug
```